**What's a golfer supposed to get out of the coaches found through PGA – Play Golf?**

According to the app's listing in the Claude marketplace, the benefit comes from two things the coach brings: expertise and on-course insight. The coaches are PGA of America Golf Professionals, and the listing says those qualities help golfers in two ways. Players come to understand their own game more clearly, and they improve where it matters most. The listing describes the coaching as personalized. These benefits are claims made by the PGA – Play Golf listing about the professionals that the app helps users find.